Caller identity is what a refusal's credit is attached to when Claude runs on Amazon Bedrock, on Amazon Bedrock (bedrock-runtime), or on Claude Models on Google Cloud (Google managed). Workspaces don't exist on these platforms, so the binding uses the identity of the caller. The bound item is the token issued by fallback credit, the Messages API beta that discounts a retry of a refused request on another model.